# Code review: a recovery script for Claude Science under WSL

The script below was written for the Linux version of the now-closed Claude Science app (access ended December 16, 2026; January 8, 2027 for Enterprise) under WSL. Its author had seen `The database is on /mnt/*`.

```bash
mv /mnt/c/science-data ~/.claude-science
wsl --shutdown
claude-science url
```

**Line 1: remove it.** The error does mean that the data folder is on a Windows drive, which Claude Science can't use under WSL. But a folder with work you need shouldn't be moved, and its database shouldn't be removed, even if the message says to. Quit any Windows copy of Claude Science from its notification-area icon, copy the whole folder somewhere safe before starting again, and contact Claude support. To start without that work, point the `data_dir` line of `config.toml`, or the `--data-dir` you use, at a folder in the Ubuntu home folder, such as the default `~/.claude-science`. The old folder stays untouched. Any non-default folder should be new and empty, since Claude Science can delete files in it that it didn't create.

**Line 2: this stops the app.** Claude Science stops when WSL shuts down.

**Line 3: wrong command after a shutdown.** `claude-science url` prints a fresh link for an app that is still running, which makes it the answer to `daemon already running`. After a shutdown, start again in the Ubuntu terminal:

```bash
claude-science serve --port 8765 --no-browser
```

Run `claude-science status` when you aren't sure whether it's running. If the start reports `port 8765 is already in use`, something else holds that port, so use another, such as `--port 8080`.